Dmitri maintains the web server for a pet-supply wholesaler. A manager has typed a request into the staff portal, and Dmitri's endpoint has to turn it into a streamed reply while recording who asked for any changes.

The `merchant_agent_runtime` package in Anthropic's `commerce-agents` repository handles this with a `MerchantAgent` (here `agent`) and a few host-side steps:

```python
from commerce_common.streaming import to_sse
from merchant_agent import MerchantSessionContext, MerchantSessionState

state = MerchantSessionState()
session = MerchantSessionContext(session_id=sid, merchant_id=mid, operator=who)
async for event in agent.stream_turn(messages, session, state):
    send(to_sse(event))
await agent.update_memory(messages, session)
```

The host keeps one `MerchantSessionState` per session, because it holds provenance and approval marks. The `operator` value is stamped on the changes the session stages, which answers Dmitri's question of who asked. `update_memory` is called after the reply, and its extraction runs on `memory_model`.